An executive slide showing Claude Code's daily output could list sessions, lines changed, commits and pull requests, and the Claude Code Analytics API has a field for each. Distinct sessions started by a user or API key are in `num_sessions`. Lines that Claude Code added or removed across all files are in `lines_of_code.added` and `lines_of_code.removed`. Git commits and pull requests created through Claude Code's commit and PR functionality are in `commits_by_claude_code` and `pull_requests_by_claude_code`. All of these sit in the record's `core_metrics` object.